**Decision guide: which google-cloud-sdk release introduced what you need**

This guide is for TypeScript developers who use the google-cloud-sdk package in Anthropic's SDK repository, anthropics/anthropic-sdk-typescript. Start from your need and find the release that introduced it.

**You work with Managed Agents and need `execution_identity`.** That identifier was added to Managed Agents agents in the package's API support in version 0.1.0, released on 2026-10-14.

**You need message threads.** API support for them came in version 1.1.0 on 2026-10-22. A project pinned to 1.0.0 or to a 0.x version predates that support.

**You need to import a package's `package.json`.** Version 1.2.0, dated 2026-12-09, added support for importing `package.json` from each package. A project on 1.1.0 has message threads but predates this addition.

**You need to switch off the SDK's tracing through the environment.** OpenTelemetry tracing, which records operations as spans, was added natively to the client in 0.1.0 (2026-10-14). Setting an environment variable disables it:

```sh
export ANTHROPIC_OPEN_TELEMETRY=false
```

The variable is an alternative to passing `openTelemetry: false` to the client.

**You have several needs at once.** Take the highest version among them as your minimum.

| Needs | Highest introducing release |
|---|---|
| `execution_identity` and disabling tracing with `ANTHROPIC_OPEN_TELEMETRY=false` | 0.1.0 |
| `execution_identity` and message threads | 1.1.0 |
| Message threads and importing `package.json` | 1.2.0 |